# Worked example: print Claude's text live and keep the full Message (Java)

A command-line program should show Claude's answer while it arrives and afterwards hold the whole response as one object. The Anthropic Java SDK covers the first need with streaming, which delivers `RawMessageStreamEvent` chunks that can be handled on arrival, and the second with `com.anthropic.helpers.MessageAccumulator`. The accumulator records the events as they pass and assembles a `Message` similar to the one the non-streaming API returns.

```java
AnthropicClient client = AnthropicOkHttpClient.fromEnv();

MessageCreateParams createParams = MessageCreateParams.builder()
    .maxTokens(1024L)
    .addUserMessage("Hello, Claude")
    .model(Model.CLAUDE_OPUS_5_6)
    .build();

MessageAccumulator messageAccumulator = MessageAccumulator.create();

try (StreamResponse<RawMessageStreamEvent> streamResponse =
         client.messages().createStreaming(createParams)) {
    streamResponse.stream()
        .peek(messageAccumulator::accumulate)
        .flatMap(event -> event.contentBlockDelta().stream())
        .flatMap(deltaEvent -> deltaEvent.delta().text().stream())
        .forEach(textDelta -> IO.print(textDelta.text()));
}

Message message = messageAccumulator.message();
```

The program proceeds in five steps:

1. `MessageAccumulator.create()` makes the accumulator before the request starts.
2. The synchronous client's `createStreaming` returns a `StreamResponse`, which try-with-resources manages.
3. `peek(messageAccumulator::accumulate)` comes first in the pipeline, so each event reaches the accumulator before any is filtered out.
4. The two `flatMap` calls narrow the events to content block deltas and then to text deltas, the increments of text that `forEach` prints.
5. After the stream is consumed, `message()` supplies the accumulated `Message`.

`IO.print()` is JDK 25 syntax; the SDK calls themselves are identical from Java 8 onward. If the object to be assembled is a `BetaMessage`, use `BetaMessageAccumulator`, which works the same way.